**The `Content` field of `SearchResultBlockParam`**

`Content` on `anthropic.SearchResultBlockParam`, in the Anthropic Go SDK, holds the retrieved text of a Claude API `search_result` block. Its type is a slice of text blocks, `[]anthropic.TextBlockParam`, and not a plain string. Each element carries its words in a `Text` field, so even a single sentence is written as a slice with one element.

```go
Content: []anthropic.TextBlockParam{{Text: "Send the API key in the Authorization header."}},
```